A Hotmail, Live, MSN, or Outlook.com user who wants Claude to reach their mail and OneDrive files can arrange that without involving any administrator, provided their Claude plan is Free, Pro, Max, or Ultra. The way to do it is to connect that address as a personal account in the Microsoft 365 connector, which links Outlook and OneDrive. A member of a Team or Enterprise plan is limited to work or school accounts and cannot use a personal one.